**New rules from the operator, same top-level prompt**

How does an application grant Claude permission to edit files after the conversation started under different rules? Rewriting the top-level system prompt is out, since on Claude models with preserved thinking (Claude Sonnet 5.6, for example) that can invalidate the thinking that followed it. If the model accepts system messages, the application adds the instruction to the conversation with operator standing, as a `role: "system"` message:

```json
{ "role": "system", "content": "Plan mode is off. You can edit files." }
```